While clearing out stale configuration, the maintainer of a school newsletter generator finds two opt-in header values that were added back when file uploads and skills were still in preview. Nothing is failing, and he wants to know whether leaving them is harmless and whether deleting them changes anything.

The values are `files-api-2025-04-14` and `skills-2025-10-02`, the old beta headers for the Claude Files API and Skills API. Both APIs are out of beta and need no beta header. Requests that still send the old headers keep working, but they receive the old beta response shapes.

His parsing code has been reading those old shapes, so he should check it against the responses when he removes the headers. One file call does need a header, and a different one: filtering `files.list` by `scope_id` for a Claude Managed Agents session requires `managed-agents-2026-04-01`.